The code execution tool on the Anthropic API, which lets Claude run Python in a sandbox, has five key use cases in Anthropic's May 22, 2025 announcement:

- Financial modeling: financial projections, investment portfolio analysis and complex financial metrics.
- Scientific computing: simulations, experimental data and research datasets.
- Business intelligence: automated reports, sales data analysis and performance dashboards.
- Document processing: extracting and transforming data across formats.
- Statistical analysis: regression analysis, hypothesis testing and predictive modeling.